"Test MCP independently" is a step that Anthropic's "The Complete Guide to Building Skills for Claude" recommends when a skill loads but its MCP calls fail. The author asks Claude to call the MCP directly, without the skill, using a request such as "Use [Service] MCP to fetch my projects." If the direct call fails, the guide concludes that the issue lies with the MCP and not with the skill.